**Which spelling targets an MCP tool?**

To enable or disable one tool from a Model Context Protocol (MCP) server, use the name that the server itself reports, with nothing added. A tool reported as `list_issues` is written as `list_issues`, as in `{"name": "list_issues", "enabled": true}`. In a Claude Managed Agents (beta) agent definition, this bare tool name is the value for `name` in an entry of the `configs` array on the server's `mcp_toolset`.